Picsart Media Studio is a plugin listed in the Claude marketplace on claude.com. It lets users create, edit, and render videos and images in Claude. The listing carries the tagline "Turn your clips and photos into finished videos." Both moving and still media are covered, and the three activities named for the plugin run from creating a piece through editing it to rendering it.